**Vulnerability disclosure routing (MCP Security IG)**

The Model Context Protocol (MCP) Security Interest Group handles vulnerability disclosure routing. It provides a known point of contact for reporters who have filed a private security advisory against an MCP repository and need help reaching the right maintainer. The group also works with the SDK maintainers on two things: coordinated handling of SDK security advisories and cross-SDK security defaults.